**Memo to the chat team: implementing the "short answers" toggle**

Our Python assistant calls the Claude API with a long, stable system prompt under prompt caching. Caching is a prefix match: a byte changed anywhere in the prefix invalidates everything after it. The new toggle can flip at any turn, so we need to decide where its instruction lives.

The API gives an operator (our application) two channels. One is the top-level `system` parameter. The other is a `{"role": "system", ...}` entry in `messages`, intended for instructions that show up mid-conversation and available only on models that support it.

**Recommendation:** append the entry and leave `system` alone. Editing `system` changes the cached prefix. An appended system entry preserves that prefix, and the instruction still carries operator authority. The same approach suits any later mode switch or injected state.

```python
response = client.messages.create(
    model=MODEL_ID,
    max_tokens=16000,
    system=[{"type": "text", "text": STABLE_SYSTEM, "cache_control": {"type": "ephemeral"}}],
    messages=history + [
        {"role": "user", "content": user_message},
        {"role": "system", "content": "Terse mode enabled - keep responses under 40 words."},
    ],
)
```

Here `client` is an `anthropic.Anthropic()` instance, `STABLE_SYSTEM` is our fixed prompt, `history` holds the earlier turns and `user_message` is the newest user text. The `cache_control` marker makes the fixed prompt cacheable. The toggle instruction sits after the newest user turn and closes the list, which is a permitted position.

**Dependency:** access is decided by the model. No beta header is involved, and the call is the ordinary `client.messages.create`. Before we ship, someone must confirm that `MODEL_ID` names a model that supports mid-conversation system messages, since unsupported models return a 400.